**Q: A job was still running on my cluster when my standalone Claude Science app access ended. Where's the output?**

It's in the scratch directory that the app used on your cluster or server. If you don't know where that is, try common locations: `$SCRATCH`, `$WORK`, `/scratch/$USER`, `~/scratch`, or `~/.claude-science-scratch`.

Once the job finishes, log in and list the jobs, substituting your scratch directory:

```bash
ls -lt <scratch directory>/.claude-science/jobs/
```

Each job has its own folder, and the most recently changed one appears first. Copy the files you need from the job's folder, because results of jobs sent over SSH don't move to Claude automatically. The same steps recover files over about 100 MB that stayed on the cluster or server.